**Q: My Makefile sets the region with `?=`, yet everything runs against another region. Is it true that an exported shell variable beats `?=`?**

Yes. The `?=` operator sets a variable only if it is not already defined, and exported shell variables count as defined. So this in your shell:

```bash
export AWS_REGION=<WRONG_REGION>
```

silently overrides this in the Makefile, and all commands run against the wrong region:

```makefile
AWS_REGION ?= <TARGET_REGION>
```

LEARNINGS.md in Anthropic's archived riv2025-long-horizon-coding-agent-demo repository records this problem and an aggravating factor. That project's Makefile had `export AWS_REGION` at the top, which re-exports the possibly wrong value into every subprocess. LEARNINGS.md calls the combination a "sticky" leak that is extremely hard to diagnose.